PHP's `array` type does not record what the elements are, so a profile holding a list of addresses needs its element type declared separately. In the Anthropic PHP SDK, structured output classes (which define the JSON schema for Claude's response) can name the nested `StructuredOutputModel` class for such a list through `itemClass` on the `#[Constrained]` attribute.

```php
class Address implements StructuredOutputModel { use StructuredOutputModelTrait; public string $street; }

class Profile implements StructuredOutputModel
{
    use StructuredOutputModelTrait;

    #[Constrained(itemClass: Address::class, minItems: 1)]
    public array $addresses;
}
```